Code that switches between the two back-end unlink routes of Linked billing has to change its credential and its headers along with the URL. Proving who you are with your app's client authentication, with no beta header at all, goes with the revocation request on `auth.claude.com`. Presenting your operator service account's access token plus `anthropic-beta: user-profiles-search-2026-08-30` goes with the Claude API's `POST /v1/user_profiles/{id}/unlink`, which returns `404` if that header is missing. Linked billing is part of Claude Platform OAuth, which is in beta and subject to change.